After inheriting a colleague's desktop video project, a build engineer hits this failure at the linking step:

```
error LNK2019: unresolved external symbol "CreateZoomVideoSDKObj"
```

The cause, says the Zoom plugin's build errors guide for the Zoom Video SDK for Windows, is that the SDK library is not linked. In the project layout the guide expects, that library is `sdk.lib`, and it lives in the `SDK/lib/` folder. The project must link it, which takes two Visual Studio settings. First, under Linker → General → Additional Library Directories, the engineer adds the folder:

```
$(SolutionDir)SDK\lib
```

Second, under Linker → Input → Additional Dependencies, the engineer names the file:

```
sdk.lib
```

The DLLs, including `sdk.dll`, are kept separately in `SDK/bin/` and are copied to the output directory.